**Q: What can make the Slack × Claude Managed Agents bridge drop a reply it had signed properly? Some of our agent runs are very long.**

A: Age and secret rotation both can. The bridge in Anthropic's claude-quickstarts repository signs each reply route, and the signed text includes an issued-at time. A route older than 24 hours is refused, so one whose delivery keeps failing doesn't stay live indefinitely. An agent run longer than that loses its reply; if yours run that long, raise `MAX_AGE_SECONDS` in `src/route-signature.ts`. Separately, rotating `SLACK_SIGNING_SECRET` invalidates the signatures of sessions that are still running, and their replies are dropped with a log line.